**What is the Cloze MCP thing I saw in the Claude Marketplace?**

Cloze MCP is a listing in the Claude Marketplace for Cloze Relationship Management. The product it presents is the Cloze MCP Server, and the listing describes it this way: "The Cloze MCP Server lets you securely access your Cloze data and take action." The description has two parts. One is reaching the data you keep in Cloze, and the other is acting on that data through the server's tools. The word "securely" is the listing's own characterization of that access. The page includes an "Add to Claude" link, which opens in a new tab.